**Search versus fetch in Claude Tag**

Search and fetch are two separate actions for Claude Tag. A search returns content from the pages it matches, and Claude reads and cites that content, so it can answer from a page the search surfaced. A fetch is what happens when Claude opens a URL, whether a user pasted it or a search returned it. The fetch comes from the sandbox, the isolated environment where the thread's work runs, and it succeeds only when the host is allowed.